# Code review: null handling for List User Activity rows

This Python function reads one row of `data` from the Claude API's `GET /v1/organizations/analytics/users` (Claude Enterprise plan, key with `read:analytics`). It draws on `chat_cowork_unified_metrics`, which is activity recorded with Chat and Cowork unified (Cowork's features inside claude.ai chat) turned on, and on `claude_tag_metrics`, which is Claude Tag activity in Slack by a user who linked a Claude account.

```python
def summarize(row):
    unified = row["chat_cowork_unified_metrics"]
    s = unified["sessions"]
    return {
        "edits": s["edit_tool_count"] + s["multi_edit_tool_count"],
        "views": unified["chat"]["distinct_shared_artifacts_viewed_count"] or 0,
        "tag_days": row["claude_tag_metrics"]["active_day_count"] or 0,
    }
```

**Both objects are optional.** Each can be omitted or null, so use `row.get(...)` and check the result.

**The `edits` sum can fail.** In `sessions`, six fields are always numbers: `action_count`, `artifacts_created_count`, `connectors_used_count`, `dispatch_turn_count`, `message_count` and `skills_used_count`. The rest can be null: `plugins_used_count`, the distinct counts of connectors, plugins, sessions and skills, and `edit_tool_count`, `file_edit_count`, `multi_edit_tool_count`, `notebook_edit_tool_count`, `write_tool_count` and `sessions_with_file_edits_count`.

**The multi-edit term adds nothing.** Claude's multi-edit tool no longer exists, so a non-null `multi_edit_tool_count` is expected to be 0. Every edit is a separate Edit call that `edit_tool_count` and `file_edit_count` already include.

**`views` always reports 0.** The field is null in every response because shared-artifact views are not currently measured. Drop it.

**`or 0` hides missing Claude Tag data.** `active_day_count` is null when Claude Tag data cannot be read for the request. If the data is readable, a row filtered by project shows 0, and any other row shows null when no covered day was measured. Keep `None`.